**Can my agent reuse a file I already uploaded, or is that only for regular Messages calls?**

*I call the Claude API directly. I uploaded a dataset once and got back an ID. Now I'm moving part of the app to Managed Agents. Do I need some other upload mechanism?*

No, the same feature covers both. On the Claude API, the Files API (upload once, receive a `file_id`, reference it later) is available with the Messages API and with Managed Agents, on all models. In a Messages request, you put the `file_id` in a `document`, `image` or `container_upload` block. With Managed Agents, you either mount the upload in the session's sandbox, where it appears read-only under `/mnt/session/uploads`, or cite the `file_id` in an `image` or `document` block of a `user.message` event.